A game studio's tools engineer has already defined an assistant for fixing build scripts and has an ID for it, along with an ID for the container setup it should run in. What he lacks is the line of code that opens a first working conversation.

Claude Managed Agents calls that conversation a session: a running instance of an agent inside an environment, which is the template for provisioning the container. With the TypeScript SDK, where `agent` is the object returned by `client.beta.agents.create()`, he writes:

```ts
const session = await client.beta.sessions.create({
  agent: agent.id,
  environment_id: environmentId,
  async_tools: { type: "enabled" },
  title: "Hello World Session",
});
```

Passing `agent.id` as a plain string selects the agent's latest version. The `environment_id` field names the environment, and `title` is a human-readable label. The `async_tools` setting lets the agent keep working and read messages while tool calls run. It is create-only and changes how the client answers calls.